**Where an idle project's conversations went**

Samira, a facilities analyst, returns to a Cowork project that nobody has used for months. The project is still listed and its instructions are in place, but the old chats and tasks are gone, along with a chart file that Claude had saved in one of them.

Her employer deploys Claude Desktop with its own model provider, which lets it set a period after which the app deletes old chats and tasks. A project's chats and tasks stay until nobody has used the project for that long. Claude Desktop then deletes them, together with the files Claude saved in them outside her folders. The project itself is kept, with its other files, instructions and memory. Samira now keeps files she needs in the project's folders.